**Will `ant --debug` print my API key?**

*I'm fairly new to this and want to show a teammate the debug output from a failing command. Since it dumps the HTTP headers, I'm guessing my key is sitting right there in plain text?*

No. The `ant` CLI, the command-line client for the Claude API, redacts API keys in its `--debug` output. The header line still appears, but the credential is replaced with a placeholder:

```text
Authorization: Bearer <REDACTED>
```

You can therefore see that the `Authorization` header was sent without seeing the key. Keep in mind that the trace also prints the request and response bodies, so read those over before you pass the output along.